**Automatic approvals added in Claude Code 2.1.97 and 2.1.98**

Sandbox network access prompts have been approved automatically in Claude Code's auto mode and bypass-permissions mode since 2.1.97. Filesystem commands that begin with a safe environment variable, like `LANG=C rm foo`, or a safe process wrapper, like `timeout 5 mkdir out`, also became auto-approved; the 2.1.97 and 2.1.98 entries credit that change to Accept Edits mode.